**Which beta flag and method do I need so Opus 4.8 backs up Fable 5.2 on refusals? Using Python.**

Call the beta namespace of the Anthropic Python SDK, `client.beta.messages.create`, and pass `fallbacks` as a list of objects with a `model` key:

```python
response = client.beta.messages.create(
    model="claude-fable-5-2",
    max_tokens=16000,
    betas=["server-side-fallback-2026-07-01"],
    fallbacks=[{"model": "claude-opus-4-8"}],
    messages=[{"role": "user", "content": "..."}],
)
```

If Claude Fable 5.2 declines on policy grounds, the Claude API re-runs the request on Claude Opus 4.8 within this call. The list form also accepts `server-side-fallback-2026-06-01`, while any other `server-side-fallback-*` value returns a 400. The Batches API rejects `fallbacks`. On Amazon Bedrock, Vertex AI and Microsoft Foundry, where it is unavailable, and on Claude Platform on AWS, where it isn't listed, register the client-side `BetaRefusalFallbackMiddleware` instead.